**Q: No lawyer here. Where does the commercial-legal plugin suggest finding one?**

For non-lawyers without regular attorney access, the cold-start-interview skill (anthropics/claude-for-legal) recommends contacting your professional regulator. That means the state bar in the US, the SRA/Bar Standards Board in England & Wales, the Law Society in Scotland, Northern Ireland, Ireland, Canada or Australia, or your jurisdiction's equivalent. According to the skill, most offer a lawyer referral service, the fastest starting point, and many offer free or low-cost initial consultations. Small businesses are also pointed to local law school clinics and equivalents such as SCORE mentors in the US. For individuals, it notes that legal aid organizations cover many practice areas.